**Why a second Terraform block appears in `main.tf`**

Two module blocks and two outputs in `main.tf`, the second pair under new names, are what a platform ends up with when it changes where retained Claude data is stored. That edit is made only after the current bucket's open Safety Cases, the reports of possible misuse, have been responded to and closed. The Terraform commands are then run again, notifications are set up for the new bucket, and an admin signs in to save it. The former bucket is kept working until expiry. This procedure is bucket replacement in Enterprise Frontier Safeguards (EFS), in beta on Claude Models on Google Cloud (Google managed).